A newly created integration tracker has no contract list yet, so the stated next steps are `--contracts` to import it and then `--report` for a first status summary. That guidance appears beneath the key dates (close, Required Consents deadline, rep survival expiry) and the tallies of workplan items and consents. Required Consents come from the purchase agreement's schedule, whereas Desired Consents come from diligence and carry no deadline from the agreement. This display follows `--init` in integration-management, a skill in the corporate-legal plugin of Anthropic's claude-for-legal repository.